Before setting up Claude Code by hand for your organization's LLM gateway (its proxy to the model provider), ask the gateway team for two items. One authenticates you, and it may arrive as a key string, a token string, or a command that retrieves one. The other is the gateway's address. No gateway connection works without both the credential and that address, which is called the base URL and is set in `ANTHROPIC_BASE_URL`.